**My understanding is that once I set an input-token limit on a Claude workspace, it replaces the org's limit for that workspace. Right?**

That's not how it works. A workspace limit of type `input_tokens_per_minute` or `input_tokens_per_minute_cache_aware` applies alongside the organization's limit, not in place of it. Both remain in force for that workspace's traffic.

This holds whichever type you pick. The first counts all input tokens including cache reads, and the second excludes cache reads. You set either one with the Set Workspace Rate Limits endpoint in the Claude API's beta organization reference, `POST /v1/organizations/workspaces/{workspace_id}/rate_limits/{rate_limit_id}`, and the organization's limit keeps applying afterward.